**Claude Code went completely the wrong way on my last prompt. Fastest way to undo all of it?**

Rewind to the prompt that caused it:

```
/rewind
```

Pressing Esc twice on an empty prompt does the same thing. Pick the prompt that produced the bad change, then choose **Restore code and conversation**.

There is one limit. Files that were changed only by shell commands Claude ran, such as a package install, aren't rolled back, so check those separately. The exception is a file Claude has already edited with its file editing tools in your conversation: for that file, rolling back also undoes changes that shell commands made to it afterward.